Lena manages an engineering team's automation costs and puts a spending limit on every scripted Claude Code job. She asks what happens to helper agents and long commands still running in the background when the money runs out. Does the job sit and wait for them anyway?

It doesn't. A `claude -p` run, which is Claude Code's non-interactive mode, normally stays open after Claude's turn to wait for background work such as background commands, subagents and Monitor watches. If the run has a `--max-budget-usd` cap and reaches it, Claude Code stops the remaining background work instead of waiting.

For Lena this means a capped job can end with background work unfinished, before that work has completed or timed out. When a job's report lacks a piece, the budget cap is one cause to check.